**Q: Checking my reading of the colors in claude-for-legal's vendor-ai-review: yellow doesn't block the deal, orange needs a redline, and red means stop and escalate?**

That's right. The vendor-ai-review skill in the ai-governance-legal plugin defines four severity ratings, calibrated to the positions in your team's playbook, which records a standard position and an acceptable fallback for each term.

- 🟢 **Aligned**: at or better than the standard position.
- 🟡 **Note**: within fallback but worse than standard. It is flagged for awareness and is not a blocker.
- 🟠 **Significant**: outside the standard position but within fallback. It needs a redline before signing.
- 🔴 **Critical**: outside fallback. Deployment should not proceed without resolution, and the issue is escalated as the playbook directs.